Adding a reply beneath a colleague's answer makes a business look disorganized and undercuts whoever already dealt with the thread. To avoid that, Claude is instructed not to touch a thread once another person at the business has responded, and simply to make a note of it. This edge case appears in the triage rules of the inbox-manager skill in Anthropic's Small Business plugin.